An online furniture store plans to generate descriptions for its whole catalog with Claude Opus 5.5. The developer's cost spreadsheet holds only the base rates, $4 per million input tokens and $20 per million output tokens. He suspects that submitting the work in bulk and reusing the same long style guide would change the total.

The Claude Platform Pricing page, at https://platform.claude.com/docs/en/about-claude/pricing, holds the full price list, including batch discounts and prompt caching rates. Both affect his estimate. Batch API requests are 50% off on input and output. Prompt caching, which reuses stored prompt content, has its own prices for writing to the cache and reading from it.

Cache read prices differ by model. A read costs $0.20 per million tokens on Claude Opus 5.5, so he should look up the rate again when comparing another model.